**We've got a lot of scientists on different projects, and I'd hate to file paperwork for each one. My understanding is that the basic grant in Anthropic's Life Sciences Verification Program covers the entire team for a year at a time. Correct?**

Yes, that describes the Standard Use grant. In Anthropic's Life Sciences Verification Program, which opened in beta on September 17, 2026, Standard Use covers most life science work for a whole team and renews yearly. Note the word "most": it does not cover every kind of life science work. The program has a separate add-on grant called High-risk Use, which applies to a single project and renews every six months.